A build engineer wants a quick test that tells her whether a downloaded archive of a multi-file Artifact arrived whole. Her current check looks for a folder of files and rejects any archive that lacks one.

A ZIP archive of a version's files from the Compliance API's Download Code Artifact Content endpoint (requested with `multi_file_format=zip`) holds one top-level folder named for the Artifact. Inside are an index, `files.json`, and the included files under `files/`. An archive that holds no file has no `files/` folder, so her check tests the wrong thing.

The index is written last, which makes it the useful signal. She should treat an archive as incomplete if it cannot be opened or has no `files.json` in its top-level folder. This test does not apply to a Claude Doc's or Claude Sheet's ZIP, which has no `files.json`.